Yuki's team is moving a Java assistant from demo to production. The service is built on Spring WebFlux and calls remote tool servers, yet its `pom.xml` still carries the starter copied from the Brave Search chatbot example.

For WebFlux-based applications, Spring AI offers a different client starter for the Model Context Protocol (MCP). Yuki can use it instead of `spring-ai-starter-mcp-client`:

```xml
<dependency>
    <groupId>org.springframework.ai</groupId>
    <artifactId>spring-ai-starter-mcp-client-webflux</artifactId>
</dependency>
```

The `spring-ai-starter-mcp-client-webflux` starter provides similar functionality, but its Streamable HTTP transport, the one used to reach remote MCP servers, has a WebFlux-based implementation. It is recommended for production deployments, which matches both her application stack and her goal. The group ID stays `org.springframework.ai`, so only the artifact ID of that dependency changes.